**Q: Do I have to sit and watch the channel while Claude Tag works through a long task? I've got meetings all afternoon and won't be at my usual computer.**

You can leave it running. Claude Tag, which adds Claude to a channel in a team workspace like Slack, keeps going on a task while you move on to other priorities. It lets you know when the work is done, or when a decision needs your input. Being away from your usual machine isn't an obstacle either, because you can check in and follow up from any device your workspace is connected to. The feature is available for Team and Enterprise accounts.